**Q: Checklist, please: what goes into the prompt for the subagent that analyzes a Claude app's eval results each round?**

In eval hill-climbing, this analyzer subagent proposes the round's change. Its prompt supplies three pieces of material:

- The current artifact being iterated on, such as the system prompt or skill file.
- The train-split rows of `results.jsonl`, including each case's full `grade` dict.
- The transcripts that match those rows.

It also states four constraints:

- The round's target metric, and whether higher or lower is better.
- The guardrail metrics that must not regress.
- The off-limits list.
- The noise floor on the target metric, meaning roughly how much it moves by chance.

Only train-split data goes in, and the prompt tells the analyzer not to reference test cases.